**How much of the browser's traffic passes through `urlPolicy`?**

Very little: one URL per `navigate` call. In the beta browser toolset for the Python and TypeScript SDKs, `url_policy` (TypeScript `urlPolicy`) is a function that runs before your driver's `navigate` method, the driver being your code that operates the browser. It isn't a network control. The SDK calls it for no other action, and it also skips the call when the `navigate` input is `"back"`, `"forward"`, or `"reload"`.

Clicked links, submitted forms, redirects, and the requests a page makes on its own never reach the policy. Only your driver sees those, so intercept them there and apply the same rules. Add egress rules on the browser's container for whatever no URL check can see.